A retailer runs its product-catalog writer on Claude Opus 5.6 through Claude Models on Google Cloud (Google managed). The developer set up a bucket for safety records, sees nothing arriving from this model, and suspects a broken configuration.

The empty bucket may be expected. The setup in question is Enterprise Frontier Safeguards (EFS), the beta Zero Data Retention (ZDR) offering for eligible organizations. On Claude Models on Google Cloud (Google managed), EFS might not write Claude Opus 5.6 data to the customer's bucket, and eligible customers can qualify for ZDR on that model with no bucket. Amazon Bedrock differs in the same way: the model's data might not reach the bucket, and eligible customers can qualify without one.

On Google Cloud, having a bucket doesn't settle the question. The developer should ask the Anthropic account team to confirm ZDR for Claude Opus 5.6 before relying on it.